**I'm reviewing an MCP integration. Do default values in elicitation forms change the security picture, or loosen the rule about asking for sensitive data?**

According to SEP-1034, neither happens. This Model Context Protocol proposal, created on 2025-07-22, added optional defaults to string, number and enum fields in elicitation, the feature that lets tools request information from users on demand. It states that the defaults raise no new security concerns, and that the existing guidance against requesting sensitive information still applies. Two further points support its assessment: clients keep full control over what data goes to servers, and users can see default values and modify them before submission. For a review of present-day requirements, rely on the current MCP specification, since the SEP doesn't reflect changes made after it became Final.